**Quick check: for a chat that can't be threaded, do I pass `thread=None` or some "off" value to Claude?**

Leave the field out. When a conversation can't use a message thread (the `message-threads-2026-08-12` beta on the Messages API), the Python fallback call has no `thread` argument and no `betas` argument:

```python
reply = client.beta.messages.create(
    model="claude-opus-5-6", max_tokens=16000, cache_control={"type": "ephemeral"},
    system=SYSTEM,
    messages=history + new_messages,
)
```

`SYSTEM` is your system prompt, `history` is your stored copy of the conversation, and `new_messages` is this turn's input. Since no thread holds the conversation on the server, the call includes `system` and uploads the entire conversation on every turn. You land here after `thread_unsupported_request`, or after `thread_not_found` directly following a replay.